Suppose one identity provider issues JWTs to many workloads, but only the back end `workload:prod:claude-integration-backend` should authenticate as a Claude Platform OAuth (beta) app. Any of those JWTs that fits the app's settings will be accepted by `auth.claude.com` as a client assertion. To shut out the other workloads, the developer tightens two settings on the app: its subject pattern and its claim conditions.